**Where each period of Claude for M365 work lives after a swap**

Work in Claude for M365 on Windows ends up in two places once IT has swapped an earlier store back in following a Microsoft 365 update. Chats and skills from before the update, together with anything made from the swap onward, sit in the folders that were copied in. The middle period, after the update but before the swap, is kept separately. An administrator looking for a skill or conversation from that interval will find it in the renamed folders, the ones whose names end in `.bak`.